Launch communications for Claude Enterprise follow a multi-channel strategy in four stages that Anthropic recommends:

- Pre-launch (2 weeks before): communications highlighting benefits and use cases.
- Launch day: an executive announcement, a getting started guide and the training schedule.
- Post-launch (week 1): tips and tricks, plus success stories from pilot users.
- Ongoing: weekly tips, monthly newsletters and quarterly business reviews.

The plan belongs to the change management and launch phase of a deployment.